**Q: Could someone walk me through one Claude request in Go from call to printed answer? I learn best line by line.**

Here is a single-turn request with the Anthropic Go SDK, assuming `client` came from `anthropic.NewClient()`:

```go
message, err := client.Messages.New(context.TODO(), anthropic.MessageNewParams{
	Model:     anthropic.ModelClaudeOpus5_6,
	MaxTokens: 1024,
	Messages: []anthropic.MessageParam{
		anthropic.NewUserMessage(anthropic.NewTextBlock("What is a quaternion?")),
	},
})
if err != nil {
	panic(err.Error())
}
for _, block := range message.Content {
	if textBlock, ok := block.AsAny().(anthropic.TextBlock); ok {
		fmt.Println(textBlock.Text)
	}
}
```

`client.Messages.New` receives a context and the request parameters. `Model` picks the model, `MaxTokens` is set to 1024, and `Messages` holds one user turn wrapping a text block. Check `err` before touching the result. The reply arrives as content blocks in `message.Content`, so the loop prints `textBlock.Text` only for blocks whose type assertion to `anthropic.TextBlock` succeeds.